A startup founder is drafting next year's product plan and can't decide how to treat new releases from her AI provider. She wants to know whether another company found upgrades to be costly projects or a source of improvement.

Anthropic's case study of Shortcut, the spreadsheet tool from Fundamental Research Labs, reports that each Claude model upgrade delivered measurable gains for Shortcut without requiring engineering work. The swap to Claude Opus 4.6 is the example it quantifies: benchmark accuracy went from 7.29 to 8.08 out of 10 with no prompt changes. For Nico Christie, who leads Shortcut, that pattern shapes how the team thinks about its roadmap: as Claude's capabilities improve, so does what Shortcut can offer its users. The account describes Shortcut's own experience with the upgrades up to that point.